Whether a live Claude conversation can gain a file-reading tool without an edit to its history depends on what `tools` contains already. With no non-deferred tool in the list, the option is to move the file's text, delete all earlier `thinking` and `redacted_thinking` blocks once between tool rounds, and add a regular tool in that very request. With at least one non-deferred tool present, the beta `mid-conversation-tool-changes-2026-07-01` offers another path: append the new tool marked `defer_loading: true` and announce it with a `tool_addition` block.